An accounting firm's month-end-close helper began as a single skill file, and its author listed commands, an MCP server and hooks in that file's frontmatter. Now it is being published as a plugin, and a teammate is about to copy every entry into the manifest by hand.

Most of that copying is unnecessary with the Plugins API for Claude Enterprise organizations. When a top-level `SKILL.md` declares plugin components in its frontmatter under a manifest key, such as `commands` or `mcpServers`, the server merges those keys into the manifest. The frontmatter's `description`, `version` and `license` come along too. `hooks` are the exception: they stay with the skill.

The upload still needs its one manifest at `.claude-plugin/plugin.json`, with a `name`. Wherever that file and the `SKILL.md` both set a value, `plugin.json` wins, so an outdated `version` left in `plugin.json` overrides a newer one in the frontmatter.